A translation-review platform balances traffic across two unlinked accounts. Its engineer suspects that conversations lose their reasoning when they hop accounts, but every request succeeds, so the logs show nothing.

Thinking blocks (the model's stored reasoning) from Claude Fable 5.2 and Claude Mythos 5.2 work only in the producing account or a linked one. The API drops them when another account sends them. To see those drops, send the `thinking-binding-controls-2026-08-01` beta header. The response then lists each dropped block in `input_transformations` with `reason: "organization_binding_mismatch"`.

This reporting is in beta and applies on the Claude API and Claude Models on Google Cloud (Google managed). The engineer can log the entries with that reason to learn which conversations were affected, then route each conversation back to the account where it started.